# Choosing among TeammateIdle, ConfigChange and CwdChanged in Claude Code

Claude Code hooks run a handler automatically when an event fires. Three events cover quite different moments, and the need decides which one fits.

**"An agent team teammate shouldn't stop until its work passes a check."** Use `TeammateIdle`, which runs when a teammate is about to go idle. The hook holds the teammate in either of two ways. Exit code 2 delivers the stderr message as feedback, and JSON of the form `{"decision": "block", "reason": "..."}` delivers `reason`. In both cases the teammate continues working.

**"I want a record of settings edits, or I want to stop a running session from reloading them."** Use `ConfigChange`, which runs when a configuration file changes during a session. It serves for auditing and for blocking the reload that follows. Changes to `policy_settings`, meaning `managed-settings.json` or a file in `managed-settings.d/`, can't be blocked.

**"The environment should follow Claude from folder to folder."** Use `CwdChanged`. It runs when a shell command in the main conversation, such as `cd`, changes the working directory. Typical jobs are reloading environment variables, activating project-specific toolchains and running setup scripts. For direnv and similar per-directory environment tools, pair it with the `FileChanged` hook. Variables written to `CLAUDE_ENV_FILE` carry into subsequent Bash commands until the next `CwdChanged` event clears them.

| Event | Matcher | Can it block? |
| :- | :- | :- |
| `TeammateIdle` | Not supported | Yes, the teammate keeps working |
| `ConfigChange` | Configuration source | Yes, the reload, except for `policy_settings` |
| `CwdChanged` | Not supported, fires on every occurrence | No |